**Better use of the same material**

A dead-end approach gets discarded, a result gets checked, and the question gets restated, all before Claude Opus 5.6 writes the first line of its reply. Claude Platform calls this preparatory work thinking, and the final answer is built on it. Expect more careful handling of information from it, and do not expect additional information. Three inputs feed the reasoning, with or without the feature: the developer's prompt, the results that tools return, and what the model learned in training.